Before writing anything of her own, workshop instructor Ingrid wants a ready-made example in which an agent picks up a procedure from a codebase, consults a guide and runs a script. The public `anthropics/claude-cookbooks` GitHub repository supplies one. It ships a skill named `cookbook-audit`, with a scoring rubric in `style_guide.md` and a `validate_notebook.py` script beside its `SKILL.md`.

Mounting that repository in a Claude Managed Agents session (beta `managed-agents-2026-04-01`) provides a skill with instructions, a reference file and a runnable script in one go. Ingrid adds a `github_repository` resource with the `url` `https://github.com/anthropics/claude-cookbooks`, checks out `main`, and supplies a fine-grained personal access token with public-repo read access. She runs the session on an Anthropic-hosted `anthropic_cloud` environment, because self-hosted sandboxes don't clone GitHub repositories and so never discover repository skills.